To let the API choose its own default effort for a model, Claude Code has to send no effort level at all. You get that by setting the environment variable `CLAUDE_CODE_EFFORT_LEVEL` to the value `unset` or to `auto`; both have this result. Note that `unset` here is a literal value that you assign to the variable, as in this `~/.claude/settings.json` entry:

```json
{
  "env": {
    "CLAUDE_CODE_EFFORT_LEVEL": "unset"
  }
}
```